**One span for every request**

Teams that monitor their services with traces may want Claude API traffic from a TypeScript or JavaScript application to appear there too. The Anthropic TypeScript SDK contributes one span, the trace record of a single operation, for every request it sends out. This happens when the application has done its part first, which is registering a tracer provider. The tracing standard involved is OpenTelemetry, and the thing to register is an OpenTelemetry tracer provider.